**Calling GitHub when the GitHub CLI is missing**

Some Claude Code cloud sessions run on an image without the GitHub CLI installed. Version 2.1.288, dated October 2, 2026, covered that gap with a built-in `gh api`. On self-hosted runners, the same version helped in two more situations. Anyone whose gh command was refused was shown how to express it with `gh api`, and anyone fetching a repository's lists in full got every page by passing `--paginate`.